The sandboxed bash tool in Claude Code runs on Anthropic's sandbox runtime, which defines the directories and network hosts an agent can access. It allows Claude to run commands within limits that the user sets. Anthropic said on October 8, 2025 that these commands are safer by default and require fewer permission prompts, so Claude can run more autonomously. If Claude tries to access something outside the sandbox, the user is notified immediately and can choose whether or not to allow it.